Yuki types `/diff` in her terminal to review changes, and she wants to try working without the pane it opens. She hesitates because she fears losing the command altogether.

In Claude Code, that pane comes from `cc-plugin-diff`, a built-in mod. A mod is a plugin whose event handlers run inside Claude Code. This one takes over `/diff` and draws its pane, and it is on in interactive terminal sessions. Turning it off doesn't remove the command: `/diff` stays, and Claude Code's built-in version of the command answers it.

To switch, Yuki runs `/plugin`, goes to the **Built-in** tab (the **Installed** tab before v2.1.333), searches for `cc-plugin-diff`, and disables it. Setting `disableAllHooks` or starting with `--bare` or `--safe-mode` leaves the pane in place, since those stop installed mods and not built-in ones.